A developer holding a prompt written for another AI model, or a hand-written prompt that needs optimizing, can ask Claude to rework it automatically using advanced prompt engineering techniques. Anthropic calls these two cases the ideal uses for a tool it added to the Anthropic Console in October 2024. The tool starts from a prompt that already exists and is known as the prompt improver.